**Claude Tag: channel rule limit and announcement channels**

Claude Tag, which covers Claude in Slack and its admin settings, received two changes in the Claude Code 2.1.293 release of October 7, 2026. The limit on channel rules in Claude Tag admin settings rose from 20 to 50, for each workspace and for the organization-wide Slack page. Separately, Claude in Slack was changed to join announcement channels, where only admins can post, without posting its intro.